A Team or Enterprise organization may get a default design system in Claude without choosing one there. Three things must be true: no default has been set in Claude yet, the design system that was the default on the standalone Claude Design site has moved over, and it is shared with everyone. Under those conditions the standalone default becomes the Claude default as well.